**A desktop link reused on a phone**

Hana's team has a Claude Code link written for their computers that names a folder and a file. She tapped it on her iPhone and found that neither value had any effect.

This is expected behavior. The `folder` and `file` parameters of `claude://` Code links are desktop-only, and the Claude mobile apps for iOS and Android ignore them.

For the mobile version of the link, Hana can use the parameters that `claude://code/new` supports there: `q` (prefilled text), `mode` (`plan` or `code`), `repo` (a GitHub repository in owner/name format), and `branch` (which requires `repo`). For example:

```
claude://code/new?repo=anthropics%2Fclaude-code&branch=main
```

The repository is pre-selected only if it is in her connected GitHub account. Values must be URL-encoded, and her account needs Claude Code access.